Freelance developer Sofia has a client who wants a support chat bubble inside their app, with the chat able to confirm who each signed-in user is. That means writing code on both the server and the browser side. The Install Messenger skill in the Intercom plugin for Claude Code handles this task. According to the plugin's marketplace listing, the skill generates production-ready backend and frontend code that adds the Intercom chat widget, called the Intercom Messenger, to an app. The listing says the generated code uses secure JWT-based identity verification, which addresses the client's request to confirm user identity. Sofia starts it with the `/intercom:install-messenger` command followed by the framework her client's app uses.